**A valid request that can still stall the conversation**

Passing API validation doesn't always mean that an async tool result lands as intended. On a model with async tool support, a late result sent together with a paused response may be taken by Claude for text inside a different tool's output, after which Claude might inform the user and wait. Avoid this in the Claude Messages API by saving the result for after the next unpaused response. The case arises when a server tool or MCP connector call is unfinished and `stop_reason` is `pause_turn`.